**Q: If our S3 bucket goes unwritable overnight, does Claude traffic stop on the spot?**

*I'm planning on-call coverage for a workspace on Enterprise Frontier Safeguards (EFS) with customer-owned storage. I assumed writes would just queue up somewhere until morning.*

Traffic doesn't stop immediately. EFS is in beta, and while Anthropic can't write to an Amazon S3 bucket that holds Sealed Safety Data, requests keep working through a grace period of up to 24 hours. Once that period runs out, Anthropic might refuse requests to the workspace.

Your queueing assumption is the risky part. Anthropic retries the writes for a limited time only, and it doesn't redirect the data to Anthropic-managed storage. Working requests therefore don't mean the data is being saved, so restore the bucket as soon as you can.